Inheriting a subtitle translation service, a new maintainer finds that each Messages API call carries several opt-in headers for pre-release features. The commit history shows they were added one by one, and nobody ever took any out. The service runs on Claude Opus 4.7, and the maintainer's first task is the move to `claude-opus-5-6`.

These are beta headers, and the migration is the time to prune them. The Claude Opus 5.6 migration checklist says to remove beta headers that the model doesn't need. The maintainer goes through the list, deletes the ones Claude Opus 5.6 doesn't need, and tests translations in development.

The step is listed for code coming from Claude Opus 4.7, 4.6, 4.5 or 4.1. It doesn't appear for Claude Opus 4.8, Claude Opus 5, Claude Opus 5.5, or Claude Sonnet 5, 5.5 and 5.6.